Inference hooks and the Compliance API differ first in timing. With inference hooks, each governed prompt goes to your organization's AI security server ahead of inference, and the server can deny it in real time. Anthropic's Compliance API acts afterward: it retrieves records once the activity has happened. In exchange it returns richer data, for example organization settings and full non-text files.